**Finding where sessions are handled**

A backend engineer studying the telecom demo in Anthropic's anthropics/commerce-agents repository wants to see how sessions are stored. She searches the telecom folder and wonders why the store is not there.

It lives in `examples/demo_common/`, which holds the host code that all four example APIs share. The folder splits the work by file:

- `host.py`: the app and its middleware
- `sessions.py`: the session store
- `storefront.py`: the storefront routes
- `merchant.py`: the merchant router
- `memory.py`: the memory routes and the fixture seeder
- `*_fixtures.py`: helpers for the mock backends

She opens `sessions.py`. Because retail, travel, telecom and entertainment all use this code, what she learns there applies to every vertical, and an edit to the folder reaches all four APIs instead of the telecom one alone.